Ramp Rate is the part of Ramp Data that covers vendor adoption, pricing, and switching trends, and the Ramp Data MCP exposes it to Claude users. Three of the Ramp Data MCP's Ramp Rate tools are vendor tools, named for resolving a vendor, getting a vendor profile, and comparing vendors. The Ramp Data plugin in the Claude marketplace lists them as follows:

```
ramp_rate_resolve_vendor
ramp_rate_get_vendor_profile
ramp_rate_compare_vendors
```